To track how many people use Chat and Cowork unified (claude.ai chat with Cowork's features) each day, week, or month, read the activity summaries of the Claude Enterprise Analytics API. The matching fields are `chat_cowork_unified_daily_active_user_count` for days, `chat_cowork_unified_weekly_active_user_count` for weeks, and `chat_cowork_unified_monthly_active_user_count` for months. For user activity, or for usage of skills, connectors, and plugins, look in the `chat_cowork_unified_metrics` object.